**Summaries that copy wording without quotation marks**

A document summary may contain passages lifted from the original with nothing to show that they are quoted. This happens more with Claude Fable 5.1 than with Claude Fable 5. Showing the model a correct case addresses it. Write a sample request, follow it with a response that paraphrases the claims and marks a single brief quotation, and finish with a rationale for why that response is right. Tags such as `<example>`, `<user>`, `<response>` and `<rationale>` can hold the parts. The result is a single complete example, and it belongs in the system prompt.